Gareth has to explain to his call-centre supervisors why the new ticket agent will periodically throw away most of its conversation. They assume that more history is always safer.

He can describe their own shift. A support agent resolves a ticket, documents it briefly in the system, closes it and moves to the next, without leaving every knowledge base article and full draft open. The Claude Cookbook tutorial of November 24, 2025 used that comparison for automatic context compaction, the Anthropic Python SDK feature (0.74.1 or later) controlled by the `compaction_control` parameter. When token usage passes a configurable threshold, Claude writes a summary, which plays the part of the brief note. The SDK clears the history, much like closing old tabs, and the work resumes from the summary.

If Gareth's agent uses Opus 4.6, server-side compaction is recommended instead.